**There's a `caller` field on a `tool_use` block, and after I sent my result I got another tool call instead of the code output. Is something stuck?**

Nothing in that pattern signals a fault. With programmatic tool calling on the Claude API, the client `tool_use` block comes from code running in the `code_execution` tool rather than from Claude directly, and `caller` names the `code_execution` block that made the call. That code has already started and is paused until your `tool_result` blocks resume it.

Reply with a user message containing only `tool_result` blocks, and pass back the `id` from the response's `container` field. The `code_execution` block's own result arrives once the code completes, which can take more than one round of tool results, so keep answering each call.